**Diagnosing stalled threads in a Claude Code project**

Projects in Claude Code (public beta on Pro, Max, Ultra, Team, and Enterprise plans) run each task as a thread, a separate session that Claude starts and tracks. When several threads assume something wrong, work around missing access, or stop with "blocked", one gap in the project's setup is usually responsible, not each individual task. Find out which threads are sound before changing anything. Ask in the project conversation: "For every open thread, list what you asked it to do, what it assumed or couldn't reach, and what it's waiting on." Claude reads each thread and replies there.